**Q: New key saved on the proxy VM. How do I know it works? (Claude Code self-hosted Agent Proxy)**

Run the proxy's health check, `doctor`, as the proxy's account and give it the key file. On the proxy's VM, the command looks like this:

```bash
sudo -u agent-proxy -H /var/lib/agent-proxy/.local/bin/claude self-hosted-agent-proxy doctor --key-file /etc/agent-proxy/agent-proxy-key
```

Find the `API:` line in the output. For a working key, that line ends in `answered and took the agent proxy key`. If it ends any other way, look up the error that the Agent Proxy shows, and leave the old key unrevoked in a planned replacement, since the old key should be revoked only after this line passes.